A veterinary booking startup automated its monitoring setup during an early release of Anthropic's trace export. Its provisioning script still adds a dated beta header to every call, and the engineer who inherited it wonders whether it is about to break.

The script manages telemetry destinations, the records that tell the Claude API which OTLP endpoint receives OpenTelemetry spans and how to authenticate with it. Requests carrying this header continue to work:

```
anthropic-beta: telemetry-destinations-2026-08-11
```

The same goes for calls made by SDK and CLI versions released during the beta. Responses to such requests still use the beta's field names, so the script's parsing stays valid for as long as it sends the header. Migrating takes two edits, made together: delete the header from the requests, and read the new names, such as `delivery_health.traces.last_error` where the code used to read `delivery_health.last_error`.